Dana builds internal tooling and has written a changelog procedure that teams across a dozen repositories want. Committing a copy to each repository has already produced several drifting versions.

Packaging it as a plugin skill in Claude Code gives her one copy to distribute. A skill is a folder with a `SKILL.md` file of instructions for Claude, and inside a plugin it lives at `<plugin>/skills/<skill-name>/SKILL.md`. The path has `skills/` directly under the plugin folder:

```text
release-kit/skills/changelog/SKILL.md
```

The skill loads wherever the plugin is enabled, so each team needs the plugin enabled to get it. The command includes the plugin's name, following the pattern `/plugin-name:skill-name`. For a plugin named `release-kit`, Dana tells her colleagues to type:

```text
/release-kit:changelog
```